Some questions sent to a home-renovation estimator are trivial, such as how much paint covers a wall, while others involve several rooms and trades. Its developer keeps a hand-tuned table that assigns each kind of question a number of reasoning tokens, and the table is always slightly wrong.

The table feeds extended thinking, the manual mode in which `budget_tokens` sets the amount of thinking. On Claude Opus 4.6 that mode is deprecated. Adaptive thinking is the mode to use: Claude Opus 4.6 decides for itself how much to think, and the developer steers it through the effort parameter and no longer through a token count.

On the Claude API, effort for `claude-opus-4-6` defaults to `high`, so a request that leaves the parameter out runs at that level. With adaptive thinking in place, the developer can delete the table along with the `budget_tokens` values it produced.